Two tasks make up a cancellation of slow tool work on the Claude Messages API, and doing one never accomplishes the other. The first is halting the actual process, which only the application's code can do. The second is informing Claude that the call, answered earlier as `"running"` under async tools, is over. A `tool_result` block in `messages` with a `status` of `"failed"` handles that second task and nothing more.